**My custom search tool draws on a company-wide index that lists more tools than this particular app sends to the Claude API. May it return any name from that index?**

Only names that the current request defines. A custom tool search returns `tool_reference` blocks, each naming a tool through `tool_name`, and every tool named this way must have a matching definition in the request's top-level `tools` parameter. Those definitions normally carry `defer_loading: true`, so they stay out of Claude's context until your search references them. A reference to a tool that the request doesn't define causes a 400 error such as "Tool reference 'unknown_tool' not found in available tools". Either filter your index results against the `tools` array or add the missing definitions to it.